The Claude Academy tutorial "Hire and onboard a new team member with Claude" is built around one scenario. An operations manager has an open seat for a development associate, and she works with Claude Cowork to fill that seat and bring the new associate on board. The manager is the person doing the hiring, and the development associate is the role being filled.